Set to `true`, `pause_after_compaction` makes the Claude Messages API stop as soon as it has generated a compaction summary, without going on to produce the response. The parameter is a boolean in the `compact_20260112` edit, which enables threshold compaction, the beta feature (header `compact-2026-01-12`) that summarizes older context once input tokens reach a threshold. Its default is `false`. The stop gives the application a chance to add content blocks, such as recent messages worth preserving or instruction-oriented messages, before continuing.

```python
context_management={
    "edits": [{"type": "compact_20260112", "pause_after_compaction": True}]
}
```